An operations analyst at a property management firm keeps a pile of hand-written `if` checks for the notes that Claude asks her Python script to save: is there an author, is the email an email, is the priority in range?

Pydantic models can declare those rules instead. The Claude Cookbook recipe on Pydantic and tool use (April 12, 2024), which calls the Claude API through the Python SDK with `claude-opus-5-5`, defines three:

```python
from pydantic import BaseModel, EmailStr, Field

class Author(BaseModel):
    name: str
    email: EmailStr

class Note(BaseModel):
    note: str
    author: Author
    tags: list[str] | None = None
    priority: int = Field(ge=1, le=5, default=3)
    is_public: bool = False

class SaveNoteResponse(BaseModel):
    success: bool
    message: str
```

`Author` and `Note` validate the input that Claude sends to the `save_note` tool. Priority runs from 1 to 5 with a default of 3. `SaveNoteResponse` describes what the tool returns.